**I'm looking at my bucket after using the Agent SDK's example S3 session store, and there are lots of little files per session. Shouldn't there be one transcript file?**

Many small files are the intended design. The reference `S3SessionStore` adapter for the Claude Agent SDK for TypeScript saves a transcript as JSONL part files at this path:

```
s3://{bucket}/{prefix}{projectKey}/{sessionId}/part-{epochMs13}-{rand6}.jsonl
```

Every `append()` call writes a new part, and `load()` rebuilds the transcript by listing the parts, sorting them and concatenating them. Ordering relies on the client-side wall clock, so several writer instances with clock skew above 1s may get out-of-order `load()` results; use NTP or a single writer per session. Beyond 1000 part files, `load()` still paginates correctly but latency grows linearly, so consider periodic compaction. The adapter is reference code, not maintained for production.